Putting a survivor of sexual violence in contact with a trained human is the mission that sets the limits on AI at one crisis support organization. No triage bot greets the survivor. "AI is not going in front of the survivor," its CTO, William Bondurant, said, adding that Claude's work leads toward the human connection and never stands in for it. The organization is RAINN, which runs the National Sexual Assault Hotline.